An agent that defines 50 strict tools in one request exceeds the cap of 20 on Claude Opus 5.5 but fits on Claude Opus 5.6, where a request can include 256. Strict tools are those that use the Claude API's strict tool use feature. The larger allowance is part of the higher schema complexity limits that Claude Opus 5.6 has compared with its predecessor.